A new sales development rep has inherited a thin spreadsheet of company names, a CRM (customer relationship management system) sorted into a few huge groups, and no script for his calls. Clay, an AI-powered outreach platform profiled in an Anthropic case study, has a feature for each of those three problems. Claygent, its AI research agent, helps build lead lists and enrich them. The data organization feature turns broad CRM segments into specific, targeted lists, which would help him narrow those oversized groups. The platform also generates personalized messaging, producing tailored content for cold calls and email campaigns. The case study says this tailored content leads to increased revenue at lower costs.